**Which scopes do I pick for a parent-level Claude API key? I want it to manage group membership.**

Choose the group scopes. For keys created in the parent organization console at admin.claude.com (centralized management, beta on Enterprise plans), `read:rbac_groups` and `write:rbac_groups` let a key read or manage groups and their members.

Compliance scopes are a different family. A scope such as `read:compliance_activities` gives the key access to the Compliance API, and these scopes need the Compliance API switch on the API keys page to be on.

Take care with `delete:compliance_user_data`. A key holding it can permanently delete data in any organization under the parent, which is why you have to confirm it before the key is created.